A product manager at a travel company is scoping which ways of reaching support an Android app could offer, and he asks his developer for the list of options. For the Zoom Contact Center SDK for Android, the Zoom plugin's `contact-center/android` skill names four channel services, each obtained through its own getter:

```
getZoomCCChatService()
getZoomCCVideoService()
getZoomCCZVAService()
getZoomCCScheduledCallbackService()
```

The first returns the chat service and the second the video service. The third is for the ZVA channel, and the fourth is for scheduled callbacks. In the skill's summary these four sit beside the SDK manager, `ZoomCCInterface`. With the list in hand, the manager can map each feature on his plan to one of the four calls.